Which parts of a reply should be copied forward when a bike-route planner condenses an old conversation but keeps its latest exchange? That reply mixes reasoning, a map-tool call and text for the rider.

When recent turns are reinserted after a `compaction` block (the summary from threshold compaction, a Messages API beta with header `compact-2026-01-12`), text and tool blocks stay unchanged. The assistant turn loses its `thinking` and `redacted_thinking` blocks, and the turn is dropped if nothing remains. In Python, where assistant messages store `response.content`:

```python
preserved_messages = []
for message in messages[-3:]:
    if message["role"] == "assistant":
        content = [
            block
            for block in message["content"]
            if block.type not in ("thinking", "redacted_thinking")
        ]
        if content:
            preserved_messages.append({**message, "content": content})
    else:
        preserved_messages.append(message)
```

The thinking goes because it was produced with the full history present. On models with preserved thinking, such blocks fail the prefix check after a summary replaces that history, which can cause a 400 error.